**Upgrade FAQ: Compaction in the Claude SDK Tool Runner**

The tool runner is the beta helper in Anthropic's SDKs that runs Claude's tool-calling loop automatically. These answers cover what happens to compaction of the conversation context when you upgrade.

**I upgraded and the runner's client-side compaction option disappeared. Is that a bug?**
No, the option was removed. Python lacks it from version 1.0.0. TypeScript and Ruby lack it in the releases that send API version `2026-10-21`.

**Does the runner still support compaction?**
Yes, and it supports streaming as well. One replacement is server-side compaction, and the other is a runner method that compacts when you decide.

**What does server-side compaction require?**
Enable the beta `compact-2026-01-12` and put a `compact_20260112` edit in `context_management`.

**How do I pick the moment myself?**
Python code calls `compact_before_next_turn()`, which is in `anthropic` 1.7.0 and later. TypeScript code calls `compactBeforeNextTurn()`, which is in `@anthropic-ai/sdk` 0.127.0 and later.

**Can those methods use `compact-2026-01-12`?**
They need `compact-2026-09-04` instead. The earlier-dated beta goes with the `compact_20260112` edit, and the later-dated beta goes with the two methods.

**My Python project is on a version from 1.0.0 up to but not including 1.7.0. What are my choices?**
The old option is already gone and `compact_before_next_turn()` is not yet present. Use server-side compaction, or upgrade to 1.7.0 or later.

**Where are the supported models and platforms for the on-demand methods listed?**
See the Availability section of `https://platform.claude.com/docs/en/build-with-claude/compaction-on-demand`.